**Where's the toggle for auto-importing old Claude Desktop sessions in the admin console?**

It's on the **Capabilities** page. In the Enterprise Admin Console:

1. Open **Organization settings > Desktop 3P > Capabilities**.
2. Find the **Claude.ai data import** group.
3. Click the switch labeled **Automatically import earlier third-party sessions**.
4. Click **Save changes**.

The same switch turns automatic import both on and off. While it is on, Claude Desktop copies users' earlier work on the same device so that it appears under your organization. While it is off, the app skips that migration. Set it before users sign in to your organization.